`content` follows one rule in Claude Messages API requests and another in responses. Outbound, a developer chooses between a string and an array of blocks, so `{"role": "user", "content": "Hello, Claude"}` is valid. Inbound, there is no choice of form, because a response has an array of blocks:

```json
"content": [
  {
    "type": "text",
    "text": "Hello!"
  }
]
```

Since requests accept arrays, a response's array can be sent back unchanged as an `assistant` message.